**The advisor tool: two models in one request**

The Claude API offers a server-side tool in beta called the advisor tool. It lets two models share a single request. The first is the executor, a faster and lower-cost model that produces most of the tokens. The second is the advisor, a higher-intelligence model that gives strategic guidance partway through generation. The division of labor is deliberately uneven: the executor does the bulk of the writing, and the advisor is consulted for planning.

Each model is named in a different place. The top-level `model` on the request selects the executor. The advisor is selected by a second `model` field, which sits inside the advisor's tool definition:

```json
{
  "type": "advisor_20260301",
  "name": "advisor",
  "model": "claude-opus-5-6"
}
```

In this definition, `type` is the versioned identifier `advisor_20260301`, `name` is `advisor`, and `model` makes Claude Opus 5.6 the advisor. A request whose top-level `model` is `claude-sonnet-5` and which includes this tool has Claude Sonnet 5 generating the response while Claude Opus 5.6 advises it.

One rule governs which models can be combined: the advisor has to be at least as capable as the executor. Equal capability is allowed, so `claude-opus-5` can advise a `claude-opus-5` executor. A weaker model cannot advise a stronger one, and the API answers an invalid pairing with `400 invalid_request_error`.